**If I get to the end of AI Fluency for students, do I get something to show for it? I assumed a badge just appears once the last lesson is done.**

There is a completion badge, and a final assessment comes with it. After you finish the Claude Academy course AI Fluency for students, you have the opportunity to take that final assessment and earn the badge. So plan on the assessment as a step after the lessons instead of expecting the last lesson to be the end. The course's closing section is titled "Conclusion & badge" and has 2 lessons.